**In what order does the sector-overview skill from anthropics/financial-services do its work?**

It runs through six steps. The skill, part of the market-researcher agent plugin in Anthropic's financial-services repository, lays them out this way:

1. Define scope
2. Market overview
3. Competitive landscape
4. Valuation context
5. Investment implications
6. Output

Scoping comes first and fixes matters such as the report's purpose and depth. The three steps that follow examine the market, the companies competing in it and how they are valued. Investment implications come after those three, and the last step assembles a Word document or PowerPoint along with an Excel appendix.